**How ABC Legal's agents learn from human feedback**

ABC Legal, a U.S.-based legal document delivery company, runs a fleet of agents on Claude Managed Agents. Anthropic's customer story of August 17, 2026 describes how human judgments about those agents become approved changes to them.

Most of the company's agents begin with a human in the loop. The agent looks at a job or ticket and makes a recommendation, which a person reviews before anything is acted on. The recommendation appears either as a banner in the job, where it can be accepted or rejected, or as a post in a Slack channel, where people reply in the thread. Slack is one of four systems the agents reach through MCP wiring and credential vaults; the others are ABC Legal's own platform (over 100 tools available), Metabase for reporting and Atlassian for project management.

Agents that collect graded feedback use a three-role architecture. The roles are separate agents that share one workspace, environment and credential vault but run on different schedules:

1. The **Initial Agent** does the work, usually in real time, and records an audit trail of each action.
2. The **Harvester** runs hourly or daily and converts Slack thread replies and emoji reactions into labeled data points.
3. The **Tuner** runs weekly and drafts a pull request that changes the prompt or config. The model's weights are untouched, and a human reviews and merges the change.

The labeled dataset of good and bad calls also lets the team write evals and benchmark agents across frontier models. An agent moves to automation mode, acting on its own, only after proving as good as or better than humans on that specific task, and measurement continues afterward. Most of the fleet sits outside the three-role loop: those agents are single-task runners whose output no one grades, and they work alone.